How far an MCP client trusts a server's request, and how it presents that request to the user, stays the same whether the request arrives alone or inside an asynchronous task. A client that handles a direct `elicitation/create` request in a certain way MUST handle an elicitation delivered through a task in that same way. This equivalence covers every entry of a task's `inputRequests` field. It is a requirement of the Model Context Protocol Tasks Extension proposal, SEP-2663, dated 2026-04-27, which reflects the accepted design rather than any later specification changes.